**Zero data retention changes where API requests originate**

Zero data retention (ZDR, here Legacy ZDR) comes with an architectural consequence for web applications. The Claude API rejects cross-origin (CORS) requests from an organization that has a ZDR arrangement, which rules out calling the API directly from a browser. Such an organization's web application sends its Claude API requests from the organization's own back end.